# Questions about Agent Skill metadata and when Claude loads it

An Agent Skill gives Claude instructions for a task through a file called `SKILL.md`, which may be accompanied by additional files. The questions below cover what Claude sees of a Skill, and when.

**What counts as a Skill's metadata?**
The metadata is the name and the description. They live in the YAML frontmatter at the top of `SKILL.md`, where `name` and `description` are the two required fields.

**If many Skills are available, does Claude read all of them at startup?**
No. Only each Skill's name and description are pre-loaded. The body of `SKILL.md` is read once that Skill turns out to be relevant, and any additional files are opened only as the work calls for them.

**What should go in `description`?**
It should say what the Skill does and also when to use it. The field cannot be left empty, is limited to 1,024 characters, and cannot include XML tags.

```yaml
---
name: analyzing-spreadsheets
description: Analyzes spreadsheet data and summarizes results. Use when the user asks about the contents of a spreadsheet.
---
```

**Since the body loads late, can it be as long as I like?**
Late loading postpones the cost without removing it. After Claude reads `SKILL.md`, each of its tokens competes with the conversation history and the rest of the context.

**What exactly is the Skill competing with?**
The context window is shared space. Besides your Skill, it has to hold the system prompt, the conversation so far, the metadata of the other Skills, and the request that the user actually made. That sharing is the reason to keep Skill content short.